**Q: I've practiced for years. When I give the commercial-legal setup a statute number or a deadline, I assume it simply records what I say?**

Not without a check. The cold-start-interview skill (anthropics/claude-for-legal) tells Claude to sanity-check user-stated legal facts, where they can be checked, before writing them into the configuration. That covers rule citations, statute numbers, case names, deadlines, thresholds, jurisdictions and registration numbers. If your answer conflicts with Claude's understanding or with something you pasted, it is to ask: "You said the threshold is X; my understanding is Y — can you confirm which goes in the profile? `[premise flagged — verify]`". The skill's reason is that a wrong fact written into CLAUDE.md, the plugin's configuration file, propagates into every future output.